**After an update, the model names and descriptions in our third-party Claude Desktop picker changed, though we never touched our config. Did our model list get overwritten?**

No, your configured model list and its order are unchanged. Claude Desktop v2.110.0 (2026-09-15) added model catalog support for third-party (3P) deployments: model names, descriptions, and thinking or effort options in the picker began following Anthropic's published Claude Code model catalog, matching what first-party users see. By default the app fetches the signed catalog every 5 to 15 minutes from `downloads.claude.ai`, the host it already uses for workspace and Claude Code downloads. When that host cannot be reached, the app keeps the last catalog it fetched, or the copy bundled with the app.